**Ruby + Claude on Bedrock: minimal example?**

*Which class do I instantiate, and where is the response text?*

The class is `Anthropic::BedrockClient`, available after `require "anthropic"` in the Anthropic Ruby SDK. It sends requests to Amazon Bedrock's `bedrock-runtime` endpoint. Call `client.messages.create` with a Bedrock model ID, a `max_tokens` limit and your messages:

```ruby
require "anthropic"

client = Anthropic::BedrockClient.new

message = client.messages.create(
  model: "global.anthropic.claude-opus-4-6-v1",
  max_tokens: 256,
  messages: [{role: "user", content: "Hello, world"}]
)

puts message.content.first.text
```

Take the first content block and read its text, as `message.content.first.text` does. One version caveat applies to the model shown here. The latest SDK sends API version `2026-10-21` by default, and Claude models numbered 4.6 or lower can answer it with a 400 error on Bedrock. Stay on the last major SDK version before that default and pin it.